# Four annotated requests to the Claude Academy enrollments endpoint

Each request below goes to the Admin API endpoint that lists enrollments, the records of members' Claude Academy courses. The key must have the `read:academy` scope. Without it, every request returns 403 `Missing required scopes. Got: {scopes} Needed: {scopes}`, and the solution is to create a key with that scope.

**1. No parameters**

```
GET /v1/organizations/academy/enrollments
```

All parameters are optional. The defaults give a page of 20 enrollments with the newest `created_at` first (`order_by=created_at`, `order=desc`).

**2. Oldest first, largest page**

```
GET /v1/organizations/academy/enrollments?order=asc&limit=1000
```

The value of `limit` can be anything from 1 to 1,000.

**3. A time window**

```
GET /v1/organizations/academy/enrollments?order_by=updated_at&updated_at[gte]=2026-10-01T00:00:00Z&updated_at[lt]=2026-10-08T18:04:10Z
```

The `updated_at` filters need `order_by=updated_at`, and each time needs a time zone. The start of the window is `updated_at[gte]` or `updated_at[gt]`, and the end is `updated_at[lte]` or `updated_at[lt]`. Either start filter can also return enrollments whose last change came slightly before the start time, so a few results may fall ahead of the window.

**4. The next page of that window**

```
GET /v1/organizations/academy/enrollments?order_by=updated_at&updated_at[gte]=2026-10-01T00:00:00Z&updated_at[lt]=2026-10-08T18:04:10Z&page=NEXT_PAGE
```

Here `NEXT_PAGE` stands for the `next_page` value of the previous response. The filters and the order are repeated unchanged. A response whose `next_page` is `null` is the last page.